# Troubleshooting: Claude Code auto mode did not run an action

**Symptom.** While Claude Code is in auto mode, an action is blocked or skipped, and the message refers to auto mode's safety check, the check that evaluates an action before it runs. Typical messages are:

```
<model> is temporarily unavailable, so auto mode cannot determine the safety of...
Auto mode could not evaluate this action and is blocking it for safety
Not run · auto mode's check had no usable answer
The action didn't run because the conversation is too long for auto mode's safety check
```

In the first line, `<model>` stands for the name of a model.

**Category.** All four are classed as server errors in the Claude Code error reference, including the last one, which names conversation length as the cause. That places them in the same group as general failures such as `API Error: 500 Internal server error`, `API Error: Repeated 529 Overloaded errors` and `API Error: No response from API`. The load messages `Opus is experiencing high load` and `Fable is experiencing high load` are server errors too, as is `Agent terminated early due to an API error`. Recovery steps for each are under that heading.

**Similar messages that belong elsewhere.** From Claude Code v2.1.348, two dated notices about auto mode can appear:

```
Auto mode's built-in safety check ends by <date>
Starting <date>, auto mode will require server-side safety checks
```

These two are not filed with server errors. They relate to server-side classifier review, so look up that topic when either one shows. A quick way to tell the groups apart is that these notices carry a date, while the four failure messages above report an action that could not be evaluated or did not run.